A developer who wants an MCP tool to show a form, picker, dashboard or confirmation dialog directly in the chat is building an "MCP app". Two situations make it the right moment to start: the deployment model has already been chosen with the `build-mcp-server` skill, or the developer is already certain that widgets are wanted. The skill for this work is `build-mcp-app`, at version 0.1.0, which ships in the `mcp-server-dev` plugin of Anthropic's anthropics/claude-plugins-official repository on GitHub.